**Assumptions the corporate-legal setup interview is told to avoid**

Anthropic's claude-for-legal repository contains a corporate-legal plugin whose cold-start-interview skill questions a lawyer and writes a practice profile, a config file that describes how that lawyer works. The plugin divides corporate work into four modules: M&A, Board & Secretary, Public Company and Entity Management. The skill lists failure modes, and several of them concern assumptions about the lawyer's role.

The first is that every module applies. Claude is instructed to ask which modules are live and to interview only for those, because a deal-only attorney has no need for public company governance setup. The same limit covers seed documents, the sample papers from which the skill extracts house practice. The diligence request list and the issues memo are requested only if M&A is active. A board-only attorney is not asked for diligence documents.

The second is that the lawyer is always the buyer. The skill's instruction is "Don't hard-code buy-side." The practice profile captures the house tendency but is written to be side-agnostic, and the actual posture is set for each deal through the `--new-deal` flag.

The third is that selling mirrors buying. In the skill's words, "Sell-side posture is not buy-side reversed." Counsel on the sell side anticipates what the buyer will find and manages the outward flow of information, which is different work from reviewing inbound documents. When sell-side is active, Claude is told to flag this distinction.